Everything worked in the terminal: a museum's exhibit-label agent answered requests, and commands against the local server succeeded. Then the developer moved tool execution into a container for each job, reused the same server address, and the process inside could not connect.

The address is the cause. The SDK and the `ant` CLI read the location of a self-hosted Claude Managed Agents server from `ANTHROPIC_BASE_URL`. With the quickstart stack, a terminal on the same machine uses this value:

```bash
export ANTHROPIC_BASE_URL=http://127.0.0.1:8400
```

A session's worker container, where `ant beta:worker run` executes the agent's tools, cannot reach `http://127.0.0.1:8400`. Inside that container, set `ANTHROPIC_BASE_URL` to a server address that the container can reach. For workers on another machine, that is the `https` address of the TLS proxy placed in front of the server.